Every row of a knitting pattern matters, so the developer of a pattern-explainer app does not want Claude trimming a designer's page with code before reading it. The app calls `claude-opus-5-6` through the Messages API on the Claude API and already uses a recent version of Claude's page-retrieval tool.

That tool is web fetch, and the trimming is dynamic filtering: with `web_fetch_20260209` and later versions, Claude 4.6 and later models and Claude Mythos Preview can write and run code that filters fetched content before it enters the context window. Setting `"allowed_callers": ["direct"]` on the tool turns it off:

```json
{
  "type": "web_fetch_20260318",
  "name": "web_fetch",
  "allowed_callers": ["direct"]
}
```

Dynamic filtering also affects data handling. It is the reason `web_fetch_20260209` and later versions are not eligible for Legacy ZDR or EFS ZDR by default, although web fetch is otherwise eligible for zero data retention (ZDR), with restrictions for Covered Models.